A Rust developer distributes one executable that plays several roles depending on its arguments, known as a multicall binary. She has compiled the sandbox's Windows helper into it and wants the library to launch her executable in place of the packaged one.

The Anthropic Sandbox Runtime (srt) supports this through `windows.srtWin.path`, the path to the `srt-win` binary. With the setting omitted, srt resolves the packaged file:

```
vendor/srt-win/<arch>/srt-win.exe
```

The setting is meant for embedding `srt-win`'s CLI into a multicall binary. Once she points it at her executable, spawns pass `--srt-win` as `argv[1]`. That marker lets her dispatcher recognize a call intended for the embedded CLI, so she checks the first argument for `--srt-win` and routes those calls to `srt_win::run_from_args`.